**Q: Why does the employment-legal setup in claude-for-legal care so much about where our people sit? We have one handbook for everybody.**

The `cold-start-interview` skill, which sets up the `employment-legal` plugin in anthropics/claude-for-legal, states its reasoning plainly. It calls employment law "jurisdictional down to the bone" and adds: "The right answer in Texas is the wrong answer in California." Because of that, the interview maps your footprint, meaning every state and country where you have employees. It then builds an escalation table that knows which rules apply where. Your handbook is still read as a seed document, but the location questions are what let the table distinguish one jurisdiction from another.